**How do I pull the change history for a memory store through the Claude API?**

Use List Memory Versions, a beta endpoint of the Claude API. It is a GET request:

```
GET /v1/memory_stores/{memory_store_id}/memory_versions
```

The only path parameter is `memory_store_id`, the ID of the memory store whose version history you want. Store IDs begin with `memstore_`. Each item in the response is a `memory_version` object, which records one change (a creation, a modification or a deletion) to a memory in that store. Every query parameter is optional, so a call that supplies only the store ID returns the first page of the store's history.